**Q: It's middleware on the client, so client-side fallback must catch refusals from anything I do with Claude, agents included. Right?**

Its reach is narrower than that. Client-side fallback, in which the Claude SDK retries a refused request on models you list, is available only on the Messages API. The feature is in beta, and the middleware handles calls made through the SDK's beta Messages methods, such as `client.beta.messages.create(...)` and `client.beta.messages.stream(...)` in Python. Managed Agents isn't covered. If a turn is refused there, the middleware isn't an option, and you handle the refused turn another way, following the guidance in Anthropic's "Refusals and fallback" documentation. Plan separate refusal handling for any part of your system that runs on Managed Agents.